Only one delete tool appears in the 20-tool list of this document-workflow connector for Claude, and it applies to prompts: `kolena_delete_prompt`. Three other tools deal with prompts alongside it, namely `kolena_create_prompt` for creating, `kolena_update_prompt` for updating and `kolena_run_prompts` for running them. These four make up the prompt tools of the Kolena connector listed in the Claude marketplace.